Priya runs build machines in a lab whose only route to the internet is an existing outbound proxy. She wants her agent's filtered traffic to leave through it, and she wonders what happens on the night it goes down.

`srt-proxy`, the standalone HTTP proxy of Anthropic Sandbox Runtime, has the `--parent-proxy` flag for this. A separate process called the decider approves each request. The proxy applies the decider's header edits and credential, and the allowed request then leaves in a CONNECT tunnel through the parent proxy.

```sh
srt-proxy --lifeline-fd 3 --listen-fd 4 --decider-fd 5 --ca-fd 6 \
  --parent-proxy <url>
```

Nothing goes around the parent. When it is down, there is no fallback to a direct connection. The `NO_PROXY` variable is ignored, so it cannot exempt a host, and plain HTTP is refused.